**An argument-free Python client for EFS admin calls**

The Python SDK code for saving Enterprise Frontier Safeguards (EFS, beta) storage on Google Cloud passes no credential to the client:

```python
client = anthropic.Anthropic()
```

The credential is prepared in the shell beforehand. Remove the API key with `unset ANTHROPIC_API_KEY`, sign in through `ant auth login --profile admin --admin`, and then run `export ANTHROPIC_AUTH_TOKEN=$(ant auth print-credentials --profile admin --access-token)`. Because that admin token lasts only briefly, a later call may come back with a 401 error, and the fix is to run the `export` line once more.